**Tenant administrator notification emails**

Tenant administrators in Claude for Government receive an email when one of them adds or removes an administrator. Directory sync also triggers emails in two cases. The first is when it changes the address of a tenant administrator or of a Primary Owner. The second is when it turns a tenant administrator's account off or on.